**Q: I thought Claude Code's desktop command wasn't available on Windows Arm computers. Is that still true?**

That changed on December 1, 2026. Claude Code 2.1.334 added `/desktop` and `claude --desktop` on Windows Arm computers. The first is a slash command that you type inside a Claude Code session, and the second is a flag that you pass when running Claude Code from your shell:

```
claude --desktop
```

If neither form works on your Windows Arm machine, check whether you're on a build older than 2.1.334 by running `claude --version`. Linux desktops got the same two forms in a separate release, 2.1.335, on December 3, 2026.